**Q: Since the Pixeltable plugin is in the Claude marketplace, I assume it only helps with Anthropic as the AI provider. Is that right?**

No, it covers many more providers than Anthropic. The Pixeltable plugin, which helps build multimodal AI applications on Pixeltable's declarative table framework, gives guidance on integrations with 25+ AI providers. Eight are named in its listing: OpenAI, Anthropic, Gemini, Groq, Bedrock, Together, Fireworks, and Ollama. Those eight are examples from the larger set of 25+ rather than the whole list. To connect one of the supported providers, the plugin offers the `/add-provider` slash command, which walks you through wiring up the provider as a computed column in your tables.